A typical memory tool interaction on the Claude API, with a Claude 4 or later model, has six steps. The user makes a request. Claude calls `view` on `/memories`, its memory directory. The application sends back the directory listing. Claude then calls `view` on the files that look relevant, and the application returns their contents. Finally, Claude draws on that stored information to answer the user.